The standalone Claude Code command-line tool on Claude for Government does not send telemetry to Anthropic. Two sets of settings account for this. From the first launch, the managed settings that connect the tool to Claude for Government turn off usage telemetry and error reporting to Anthropic. After sign-in, the organization's settings keep both of them off.